Team and Enterprise are the two plans for which Anthropic has made its multi-agent pull request reviewer generally available. An organization on either plan can have a team of agents check its pull requests for bugs, filter out false positives and rank what remains by severity. The feature is Code Review, which Anthropic offers as part of Claude Code.